**What's the procedure for resolving a Claude Tag proxy rule event to a credential when the event doesn't name one?**

Work through the Activity Feed in three steps:

1. Find the `ccr_agent_proxy_rule_created` event whose `rule_id` matches. This works only if the feed recorded that event.
2. Read its `injected_credential_id`. An event for a domain entry leaves the field unset.
3. Look for a later `ccr_agent_proxy_credential_rotated` event with that ID in `previous_credential_id`. If one exists, its `credential_id` is the credential's new `id`.

A proxy rule here is either a domain entry or the hosts and paths that get a Bundle credential. The Claude Tag API is in beta and limited to Claude Enterprise organizations.